**What happens to an idle or unwanted cloud session**

When a Claude Code cloud session in an Anthropic-hosted environment stays inactive for a period, its virtual machine (VM) is reclaimed, a control known as automatic cleanup. Users who no longer want a session can delete it whenever they choose. As for the record of what a session did, every operation in cloud sessions is logged to serve compliance and audit purposes, which is the control named audit logging.